Ahmed looks after a fleet of remote hosts, some on Windows and some on Linux images missing packages. He wants Claude Code simply not to start on any of them when Claude Desktop users connect over SSH, and he controls the hosts' configuration.

In each host's Claude Code managed settings he sets `sandbox.failIfUnavailable` to `true` and `parentSettingsBehavior` to `"merge"`. The first keeps Claude Code from starting where the operating system has no sandbox or a dependency is missing. The second keeps the host's settings from replacing the Claude Desktop policy, so the requirement applies alongside that policy. This holds where no server-managed or gateway settings apply.

Ahmed checks one risk: where a sandbox newly starts, a `true` for `sandbox.autoAllowBashIfSandboxed` in a user's, project's or local settings file on the host takes effect.